`system_:` and `OrHash` are two Ruby-specific details of passing a system prompt with the Anthropic Ruby SDK. The keyword has a trailing underscore so that it avoids shadowing `Kernel#system`. `OrHash` is a type alias in the SDK, and it is the reason that the text blocks in the `system_:` array can be written as ordinary hashes.

```ruby
client.messages.create(
  model: :"claude-opus-5-6",
  max_tokens: 16000,
  system_: [{ type: "text", text: "Answer in one short paragraph." }],
  messages: [{ role: "user", content: "What is the capital of France?" }]
)
```